**reference/reply_drafting.md in the inbox-manager skill**

The file `reference/reply_drafting.md` belongs to the inbox-manager skill in Anthropic's Small Business plugin, which lives in the GitHub repository anthropics/knowledge-work-plugins. Its full path is `small-business/skills/inbox-manager/reference/reply_drafting.md`. Titled "Reply drafting," it tells Claude how to draft email replies that go out under the business owner's name. It covers rules for every draft, patterns by email type, lines never to write, and what to do when the owner edits a draft.